Suppose you made a plugin in claude.ai, gave it to a colleague in your Team or Enterprise organization, and now want it to stop loading for them. Taking their name off the plugin's list of people with access has that effect. You reach the list through the same control you used to add them: open your plugin in claude.ai or the Claude desktop app, select **Share**, and remove the colleague.